Tomasz, an IT lead at a translation agency, keeps a written record of every settings change he makes to the company's tools. Before flipping one switch in the agency's Claude account, he wants to note two things: how long it takes to apply, and whether it changes anything else.

The switch is the Compliance API, which admins of eligible standalone Claude API and Claude Platform on AWS organizations can turn on themselves from the Compliance page in Claude Console. According to Anthropic's changelog, turning it on takes effect right away, so there is no waiting period for Tomasz to plan around. The same action also turns on audit logging.

His entry should therefore list two results from one step: the Compliance API is on from the moment he enables it in Claude Console, and audit logging is on as well.